The report-only-systems rules in Anthropic's Claude for Financial Advisors plugin apply to portfolio systems that run reports but return no structured holdings. They class four kinds of action as reads: searching for a household or account, looking up its current value, owner or address, listing the reports on offer, and reading a report's parameters. Because these are reads, the rules let Claude carry them out without asking the advisor for confirmation.